**Q: For years I've started the assistant's reply myself to lock in the output format. That trick is still safe on Claude Opus 5.6, right?**

Don't count on it. Writing the opening of the assistant's response yourself is called prefill, and it is one of the request settings that can make a call to Claude Opus 5.6 (`claude-opus-5-6`) return a 400 error. Two other examples are forced tool use, where the request obliges the model to call a tool, and sampling parameters, which adjust how output tokens are selected. Those three are examples rather than a complete list. Before pointing your code at `claude-opus-5-6`, find every place that prefills, forces a tool call, or sets sampling parameters, and compare it with "Request requirements" in the Claude Opus 5.6 migration guide.